**Q: After I set a process limit on my Agent SDK container, the agent's shell commands started failing. What might I be missing?**

Check whether you passed `--init`. That Docker flag reaps zombie processes, which can otherwise use up the process limit and make the agent's shell commands fail. A hardened container for Claude Code or an Agent SDK agent can pair it with resource caps:

```bash
docker run \
  --memory 2g \
  --pids-limit 600 \
  --init \
  agent-image
```

`--pids-limit 600` caps processes and threads, which guards against fork bombs. `--memory 2g` bounds memory use to prevent resource exhaustion.